A mobile developer, Sofia, has Claude work on a feature in an isolated directory and wants a reminder of which branch she started from. The Claude Code status line, a bar driven by a script that reads JSON on stdin, offers this in the `worktree` object.

It has five fields: `name`, `path` (the absolute path to the worktree directory), `branch`, `original_cwd` and `original_branch`. The last two record the directory and git branch in use before entering the worktree.

The object appears only while the session is in a worktree session. Even when it is present, `branch` and `original_branch` may be absent for hook-based worktrees, so Sofia guards both levels:

```bash
jq -r 'if .worktree then "\(.worktree.name) from \(.worktree.original_branch // "?")" else empty end'
```

For a linked worktree outside a worktree session, `workspace.git_worktree` gives the name instead.